**Q: I handle crypto books for several client companies in Breezing. I believe I can let Claude write to one company, only read another, and keep the rest out of reach. Does it work that way?**

It does. The Breezing connector gets its access from a Breezing API key, which you create in your company settings. The key is scoped to the companies you choose, and each of those companies gets either read or write permission. One client can therefore be writable and a second read-only, while companies you did not choose fall outside the key's scope. You can revoke the key at any time.